A logistics company tracks shipments in a home-grown system with its own web API. The operations admin wants Claude to look up delivery status for the team, but the system appears nowhere in Claude Tag's **Add a connector** list.

Claude Tag handles this with a custom connector, which works for any service with an HTTP API. The admin opens the form like this:

1. Go to **Organization settings > Claude Tag** at `claude.ai/admin-settings/claude-tag`.
2. Under **Claude's access**, select the **Claude's connectors** tab.
3. Click **Add**.
4. Select **Custom connector** at the bottom of the list.

If the shipment system's host isn't on that tab yet, the connector is on in every workspace and channel once the admin saves it.